Moving the working copy of the StockPilot inventory agent onto Claude Managed Agents takes about 20 seconds in Anthropic's Code with Claude 2026 workshop. Participants leave the read-only original in `agents/before/` alone and treat `agents/starter/agent.py` as the definition that gets pushed. In one step, 5 skills, 5 CSV data files and the legacy tool module are uploaded, the agent and environment are created or updated, and a link to the Console is printed. The command for all of this is `uv run deploy starter`.